**Error codes of Deny Connector Request**

The Claude API's Deny Connector Request endpoint, `POST /v1/organizations/connector_requests/{directory_connector_id}/deny`, puts its specific error code in `error.details.error_code` of the response body. The codes and their HTTP statuses are:

- `connector_request_approved` (400)
- `too_many_connector_requests` (400)
- `sandbox_egress_restricted` (403)
- `block_not_recorded` (503)

The general HTTP errors can be returned as well. The endpoint, which denies every member waiting on one directory connector, is in the beta Connectors API for Claude Enterprise organizations only. Claude Platform (Claude Console) organizations and organizations with HIPAA readiness enabled have no access.